Middleware added for one request sits inside the client's middleware in every Anthropic SDK except C#. The SDK places the added interceptor after those registered on the client, so the client's wrap it. In Python:

```python
from anthropic import Anthropic


def outer(request, call_next):
    print("outer")
    return call_next(request)


def inner(request, call_next):
    print("inner")
    return call_next(request)


client = Anthropic(middleware=[outer])
message = client.with_middleware(inner).messages.create(
    model="claude-opus-5-6",
    max_tokens=1024,
    messages=[{"role": "user", "content": "Hello, Claude"}],
)
```

`outer` prints before `inner`. The copy returned by `with_middleware()` shares the client's HTTP client, so don't close it. In C#, you set a whole new handler list for the request, and its order is the run order.